Diego's team keeps everything in one large repository. The Claude plugin catalog sits in a folder named `tools/claude`, and only the `stable` branch is meant for staff. He was about to copy the folder into a separate repository so that Claude Desktop on 3P could find it.

He doesn't need the copy. A plugin marketplace entry with a git source has two fields for this case. The `path` field names the subdirectory that holds `.claude-plugin`, when that folder isn't at the repository root. The `ref` field takes a branch, a tag, or a full 40-character commit SHA.

```json
{
  "source": "github",
  "repo": "acme-corp/platform",
  "ref": "stable",
  "path": "tools/claude",
  "credentialKind": "userGit"
}
```

With a branch or tag in `ref`, the marketplace is unpinned and follows it. Leaving `ref` out follows the default branch. A full commit SHA pins exactly which version devices get.